The Mastercard Developers server, offered as a plugin in the Claude marketplace, gives AI agents live access to Mastercard's full API catalog, according to its listing. The listing names what that access covers: endpoint specs, request and response details, and structured documentation with code samples. It also counts authentication guides among the contents of the catalog.